**What does this Compliance API error mean? It appeared after a teammate cleaned up their chats.**

```text
Artifact version not found: 'claude_artifact_version_01KmNpQrSt3UvWxYz5AbCdEfG'
```

The ID in your request path matches no artifact version that is readable through the Compliance API. Both artifact endpoints return this message, with status 404 and type `not_found_error`.

The cleanup is a plausible cause. Artifacts are usually deleted together with the chat they were created in, and that includes a user deleting the chat in claude.ai. Exceptions exist, so some content can remain after a delete. To confirm, look up the chat with Get chat messages. If `deleted_at` is populated or a `claude_chat_deleted` activity names that chat, the content is gone and the ID can leave your queue.